A product designer at an events company is sketching a drop-down menu where attendees choose which language to read subtitles in during a Zoom session inside the company's Windows app. She has a short table of nine languages and asks the programmer whether that is everything on offer.

It is not presented as the whole set. The Windows Meeting SDK captions guide in the Zoom plugin (anthropics/knowledge-work-plugins) describes its table, from English (0) to Korean (8), as common language IDs. For the full list of languages supported for the meeting, the guide points to two functions: `GetAvailableSpokenLanguageList()` for the languages that can be spoken and `GetAvailableTranslationLanguageList()` for the languages that text can be translated into. The programmer can fill the menus from these lists and then apply the attendee's choice with `SetMeetingSpokenLanguage()` or `SetTranslationLanguage()`.